`/usage` and `/cost` are the two report endpoints of Claude Platform's Usage and Cost Analytics API that a spend profile is built from:

```
GET /v1/organizations/analytics/usage
GET /v1/organizations/analytics/cost
```

The first one answers in token counts, and the second in cost amounts expressed in cents. A profile uses both, and both must be requested for an identical date range. Otherwise the tokens and the money describe different periods and cannot be compared. Access needs an organization credential, which individual accounts do not have.